**How to Start the HTML Viewer in the algorithmic-art Skill**

Anthropic's algorithmic-art skill (in the anthropics/skills GitHub repository) ships a viewer template, and its p5.js implementation begins with a Step 0 that Claude is told to complete before writing any HTML.

1. Open `templates/viewer.html` with the Read tool.
2. Study its exact structure, styling and Anthropic branding.
3. Treat the file as the literal starting point. It is not merely inspiration.
4. Leave the fixed sections exactly as shown. These are the header, the sidebar structure, the Anthropic colors and fonts, the seed controls and the action buttons.
5. Replace only the variable sections that the file's comments mark: the algorithm, the parameters, and the UI controls for those parameters.

While editing, keep the branding intact, meaning the Poppins/Lora fonts, the light colors and the gradient backdrop. The sidebar stays in its order of Seed, then Parameters, then an optional Colors section, then Actions. Four things are to be avoided: creating HTML from scratch, inventing custom styling or color schemes, using system fonts or dark themes, and changing the sidebar structure.

The algorithm that goes into the variable section follows the standard p5.js structure:

```javascript
function setup() {
  createCanvas(1200, 1200);
  // Initialize your system
}

function draw() {
  // Your generative algorithm
  // Can be static (noLoop) or animated
}
```

Here `setup()` creates a 1200 by 1200 canvas and initializes the system, and `draw()` holds the generative algorithm, which may either be static, using `noLoop`, or animated. The skill sums up Step 0 in two sentences: "The template is the foundation. Build on it, don't rebuild it."